**When did computer use show up in the Claude API, and which model was it for? I'm trying to date some sample code.**

It arrived on October 22, 2024. On that day Anthropic added computer use tools to the Claude API for use with the new Claude Sonnet 3.5, the upgraded version of that model, which became available on the API in the same release. These tools are Anthropic-defined, meaning that Anthropic specifies them instead of you.

One more date may help you place the sample. An updated computer use tool, `computer_20250124`, was released on February 24, 2025, and requires the `computer-use-2025-01-24` beta header. It added command options including `hold_key`, `scroll`, `triple_click` and `wait`.